Code that reads effective spend limits for a Claude Enterprise organization should not assume every row describes a person with `user_id`, `name`, `email_address` and `deleted`. That shape is the `user_actor` type. The alternative, `scoped_api_key_actor`, represents a scoped Admin API key acting on the organization's behalf:

```json
{"type": "scoped_api_key_actor", "scoped_api_key_id": "scoped_api_key_id"}
```

Either object appears under `actor` in the Claude API's List Effective Spend Limits response, which Claude Console organizations cannot obtain.